`pollForToken(deviceCode, interval)` is the JavaScript example of Zoom device-flow polling in the zoom-oauth skill of the partner-built Zoom plugin (anthropics/knowledge-work-plugins). It loops, sleeps `interval * 1000` milliseconds, and posts to the token endpoint with axios. It continues on `authorization_pending`, adds 5 to the interval on `slow_down`, and throws on other errors such as `expired_token` or `access_denied`.

```javascript
async function pollForToken(deviceCode, interval) {
  while (true) {
    await sleep(interval * 1000);
    
    try {
      const response = await axios.post(
        `https://zoom.us/oauth/token?grant_type=urn:ietf:params:oauth:grant-type:device_code&device_code=${deviceCode}`,
        null,
        { headers: { 'Authorization': `Basic ${credentials}` } }
      );
      return response.data; // Success - got tokens
    } catch (error) {
      const err = error.response?.data?.error;
      if (err === 'authorization_pending') continue;
      if (err === 'slow_down') { interval += 5; continue; }
      throw error; // expired_token or access_denied
    }
  }
}
```